# Choosing a first task after privacy-legal setup: a decision guide

A new user of the privacy-legal plugin in Anthropic's claude-for-legal repository faces two problems, according to its cold-start-interview skill. The cold-start problem is not knowing what to do first, and the value-proposition problem is not knowing what the plugin can do. The skill has Claude address both with one offer: a specific, tailored list of the plugin's strongest tasks. The choices below draw on that list and on the first tasks Claude is told to propose.

**You named a concrete first task during the interview.** Claude is to skip the capability list.

**You have no preference.** The skill's suggestion is `/privacy-legal:use-case-triage` on one real processing activity. It sorts the activity into a privacy impact assessment (PIA), a mandatory GDPR data protection impact assessment (DPIA), or proceed, and it surfaces conflicts with the privacy policy. The stated reason for starting here is speed: no other task shows as quickly whether the playbook is capturing the right cuts.

**You wonder whether the published policy is still accurate.** Accept the offer to diff the privacy policy against actual data collection, since the two sometimes drift.

**A customer's data processing agreement (DPA) is waiting in the queue.** Claude is to offer a pass at it.

**You need a PIA written.** `/privacy-legal:pia-generation` produces one in the team's house format, moving through structured intake, risk analysis, regulatory classification and a recommendation.

**You handle data subject access requests (DSARs).** `/privacy-legal:dsar-response` walks through one request: verify, locate, assess exemptions, draft the response letter. If DSAR volume is high, Claude is also to propose a response template built from the team's systems list.